"Create once, run many, update in place" is the lifecycle of an agent in Claude Managed Agents. Setup calls `agents.create()` a single time and saves the agent ID in config, an environment variable or a database. At runtime, every invocation calls `sessions.create()` with `agent` pointing at the saved ID. The agent is a persistent resource, not something passed fresh with each run. The runtime step in the Python SDK:

```python
session = client.beta.sessions.create(
    agent=AGENT_ID,  # saved during setup
    environment_id=ENVIRONMENT_ID,
)
```